# Decision Guide: How Closely Should You Supervise Claude Code?

Claude Code lets you set how much oversight you keep during a task through permission modes, and Shift + Tab cycles from one mode to the next. The questions below match a preference to a mode.

**Do you want to approve every step?**
Choose Manual mode. Claude requests your permission before each file edit and before each command, so you stay involved from start to finish.

**Are you comfortable with edits going through, but want a say on most commands?**
Choose Auto-accept mode. It approves file edits and common filesystem commands such as `mkdir`, `mv`, and `rm` on its own, and leaves other commands waiting for your permission.

**Would you rather not see routine permission prompts?**
Choose Auto mode. Claude proceeds without them while a safety check running in the background screens most actions. A block does not usually end the task: Claude typically looks for a safer approach or asks whether you want to go ahead.

**Do you want research first, with your source files left alone?**
Choose Plan Mode, which is in the same Shift + Tab menu. Given your prompt, Claude analyzes the codebase and researches the implementation you suggested by reading files and running shell commands. It does not edit your source files while doing so.

**What if more than one answer appeals to you?**
Among Manual, Auto-accept, and Auto there is no right or wrong pick. Two developers doing the same task can reasonably select different modes, because the deciding factor is what each person is comfortable with.